**`go install ...@latest` still gives me v1 of the `ant` CLI. Why?**

I ran my usual install command for Anthropic's `ant` CLI, expecting 2.0.0 and Claude API version `2026-10-21`. It succeeded silently, and I'm still on v1. Doesn't `@latest` mean newest?

**Answer:** On the old path, `@latest` resolves to the newest v1 release, and you get no error or warning about it. Go requires a module at major version 2 or higher to carry that version at the end of its path, so the CLI's module is now `github.com/anthropics/anthropic-cli/v2`. Insert `/v2` into your command:

```bash
# Old path: latest v1 release
go install 'github.com/anthropics/anthropic-cli/cmd/ant@latest'

# New path: v2
go install 'github.com/anthropics/anthropic-cli/v2/cmd/ant@latest'
```